Once the account's spending cap is hit, a homework-feedback tool for teachers should pause its queue and notify the owner. It should not treat the event like any other failed request. The Rust developer needs a way to recognize that one precise condition.

For a specific failure like this, the Claude API Rust SDK (beta) exposes the API error's code. `error_code()` is called on the error inside `CallError::Api`, and its result is compared with `Some(&...)` around a value of `anthropic::error::ErrorCode`:

```rust
use anthropic::CallError;

match client.messages().create(params).await {
    Ok(message) => println!("{}", message.text()),
    Err(CallError::Api(error))
        if error.error_code() == Some(&anthropic::error::ErrorCode::EnforcedSpendLimitReached) =>
    {
        eprintln!("Spend limit reached, pausing the queue: {error}");
    }
    Err(error) => return Err(error.into()),
}
```

Cases such as rate limits are checked with `kind()` and `ApiErrorKind::RateLimit`. Either way, the test rests on typed values and never on the words in the error message.